`budgetTokens` has two different statuses on recent Claude models. In the Anthropic PHP SDK it is the fixed thinking budget inside the `thinking:` array:

```php
thinking: ['type' => 'enabled', 'budgetTokens' => 4096],
```

Claude Opus 4.6 and Claude Sonnet 4.6 treat this form as deprecated. Opus 4.7+, Sonnet 5+ and Fable / Mythos 5/5.1/5.2 have removed it, so a request that includes it gets a 400 error. All of these models should use `['type' => 'adaptive']`, where Claude chooses how much to think.